**`http_methods`, `request_match`, and other renamed Claude Tag update fields**

`http_methods` is the Ruby SDK's name for `methods`, and `request_match` is the Rust SDK's name for `match`, in code that updates a Claude Tag domain entry (a Bundle's allow or block rule). Other languages change only the casing. Java and PHP write `path_patterns` as `pathPatterns`. C# and Go use `Match`, `Action`, `Ports`, `Methods`, and `PathPatterns`. All of these refer to the same fields of the Claude Tag API, which is in beta and available to Claude Enterprise organizations only.